# The List Plugin Versions endpoint

Anthropic's Plugins API exposes the version history of a Plugin through one read call, List Plugin Versions:

```
GET /v1/organizations/plugins/{plugin_id}/versions
```

The path parameter `plugin_id` is a string holding the Plugin's ID. Such IDs start with `plugin_`, as in `plugin_01JyHfbRkZvD1gW7oTqXc3Ne`.

Versions are ordered from newest to oldest. A Plugin has a `latest_version_id` field, and the version it refers to is the one at the top of the first page of results. Reading that single item is enough to see the latest version.

An example version object has `"type": "plugin_version"` and an `id` such as `pluginver_01KaZmQpRsTuVwXyZ2b4c6d8`, whose `pluginver_` beginning differs from the `plugin_` prefix of the Plugin itself. Its other fields fall into a few groups:

- **Description of the release:** `display_name`, `description`, `manifest_version` (`"1.2.0"` in the example) and `release_notes`.
- **Origin:** `created_at`, `created_by` and `plugin_id`.
- **Contents:** `components`, a list whose entries each have a `name`, a `description` and a `type` such as `"skill"`.
- **Scan result:** `content_scan`, made up of `assessment`, `reason` and `status`.
- **Reach:** `reach`, which is `"contained"` in the example.

Only Claude Enterprise organizations have the Plugins API. Organizations on Claude Platform (Claude Console) cannot use this endpoint, and neither can organizations that have HIPAA readiness enabled.